**I asked the Claude API for cost from 09:40 to 17:25 UTC, and the row says 09:00 to 17:00. Why were my times changed?**

You left out `time_bucket_width`. When that parameter is omitted on `GET /v1/organizations/analytics/cost`, each row aggregates the requested range with `starting_at` and `ending_at` each rounded down to the hour, so the report covers whole hours. Your 09:40 became 09:00 and 17:25 became 17:00. If you need minute-level rows, set `time_bucket_width` to `1m`, which requires `ending_at` and allows at most 24 hours (6 when grouping by `claude_project_id` or a tag).

Get Cost By Dimension is in beta (`anthropic-beta: analytics-usage-cost-2026-08-24`), takes a `read:analytics` or Admin API key, and isn't offered to organizations with HIPAA readiness enabled.